**I run a small store and I've never written a database query in my life. A friend told me the Triple Whale plugin for Claude is really only useful if you know SQL. Is that true?**

No, not according to the plugin's listing in the Claude marketplace. SQL is a language for querying databases, and the listing says the Triple Whale plugin works without your having to write it. It also says you don't need to switch dashboards. The tasks it names are pulling KPIs (key performance indicators), comparing channels, breaking down performance, and understanding what changed and what is driving results. You ask for these in plain language. The plugin does include a tool called `run-sql`, but the listing's claim is that users can do all of those tasks "without writing SQL or switching dashboards."